The `claude-code` Dev Container Feature from anthropics/devcontainer-features can attempt to install Node.js on its own, since it needs Node.js and npm to install the Claude Code CLI. Its README describes this automatic installation as best-effort and says it works on Debian/Ubuntu, Alpine, Fedora, RHEL and CentOS. When the feature does auto-install Node.js, it uses a compatible LTS version, Node.js 18.x.